**Q: I'm new to this. I assumed the Figma connector in Claude is purely a design-to-code thing and can't draw anything. True?**

No, it makes diagrams too. The Figma MCP server, which Claude's marketplace lists as the Figma connector, can take the prompts you write to Claude and turn them into diagrams in FigJam. Flow charts and Gantt charts are the two types the listing names, and it adds "or other diagrams," so those two are examples and not the full range. The feature is titled "Map your flows with diagrams." You could, for instance, describe the steps of a signup process in a Claude prompt and have it become a flow chart in FigJam. The connector's tool list includes generate_diagram.